An investigator who needs to rank flagged providers, or to audit a run stage by stage, finds both in the output of Anthropic's Claude for Healthcare fraud-detection skill. For ranking there is a sortable dashboard, `index.html`, showing each provider's exposure in dollars, mix of schemes, number of findings and top adjudication outcomes. For auditing there are the snapshots `referrals.json`, `adjudicated.json` and `synthesized.json`. All of these files land in a timestamped folder:

```
~/.claude/data/healthcare/fraud-detection/out/run-<timestamp>/
```